Basic science that goes deep into one specific system can be faulted by reviewers for lacking broad generality. Those reviewers assume a project must score high on both learning and generality, when either axis is enough. The scientist's answer is to concede openly that the finding may not be universal and point out that its depth of mechanistic insight rates highly on the learning axis. Anthropic's bio-research plugin calls this problem "within-category confusion" in the Optimization Function Selection reference of its scientific-problem-selection skill.